A farm-supply wholesaler uses a PHP queue worker to watch an agent reconcile stock sheets. In code review, a colleague notices that the listening loop has a single way out, which fires when the session goes idle, and asks what happens if the session is terminated.

A Claude Managed Agents event loop needs two exit conditions. The first is a `session.status_idle` event whose stop reason is not `requires_action`, a reason that means the session is waiting on the client. The second is a `session.status_terminated` event. With the PHP SDK, both checks sit inside the loop over the stream from the beta call `$client->beta->sessions->events->streamStream()`:

```php
foreach ($stream as $event) {
    if ($event->type === 'session.status_idle' && $event->stopReason->type !== 'requires_action') {
        break;
    }
    if ($event->type === 'session.status_terminated') {
        break;
    }
}
$stream->close();
```

The terminated check looks only at the event type and needs no stop reason test. Either exit leads to `$stream->close()`.